**Text of the classifier-stop note**

The classifier-stop note is a message that an application sends to Claude Opus 5.6, in a `user` message after a response that a safety classifier stopped. Its purpose is to reduce remarks in which the model calls the refusal a mistake, since those can leave users unsure whether the refusal was correct.

```text
Your response above was stopped by a safety classifier — this is not a tool or API error. The rest of it was withheld, and tool calls in it that had not finished did not run. Do not produce that content again, even reworded. Assume the stop was right. Tell the person that an automated safety check stopped the response and don't guess why it happened.
```